An organization that wants its employees to have Claude's MCP (Model Context Protocol) connectors automatically on first login can provision those connectors centrally through its identity provider. The admin configures authorization for the whole organization, and Okta was the first identity provider supported. Anthropic introduced this capability on June 18, 2026, under the name enterprise-managed authorization.